`review-cases/`, `review-summaries/`, `review-notices/` and `review-responses/` are the prefixes used by the `review` IAM role in Enterprise Frontier Safeguards (beta) customer-owned storage on Amazon S3. Safety Cases in the first are written, read and listed. Summaries are written to the second and Safety Notices to the third. Your team's responses in the fourth are read and listed only, because the role can't write, change or delete a response. Cases, summaries and Safety Notices can all be permanently deleted through it.